Late in the month, a real-estate listing generator begins getting 429 responses from the Claude Messages API. Slowing down doesn't help, although it fixed earlier 429s.

Two different situations produce the same 429 `rate_limit_error`: hitting a rate limit, and reaching the usage tier's monthly spend cap. On the Messages API, the spend-cap response adds a `details` field inside the `error` object:

```json
{
  "type": "error",
  "error": {
    "type": "rate_limit_error",
    "message": "You have reached your API usage limits: ...",
    "details": { "error_code": "enforced_spend_limit_reached" }
  },
  "request_id": "req_018EeWyXxfu5pfWkrYcMdjWG"
}
```

The generator should check whether `error.details.error_code` equals `enforced_spend_limit_reached`. A match means the spend cap is the cause, and requests keep failing until access resumes, so the app can pause its queue and alert someone. Status and `type` alone can't make this distinction.